On a whiteboard, a backend developer has sketched a service that checks for new agent jobs, prepares a folder for each one, fetches its skills, executes tools and keeps the job from lapsing. He estimates a week of work.

If the jobs are managed-agents sessions served from a self-hosted environment, the Anthropic TypeScript SDK already includes that service. The beta call `client.beta.environments.work.worker({ ... })` gives him the full worker, an `EnvironmentWorker`, which is also exported from `@anthropic-ai/sdk/helpers/beta/environments`. It polls the environment for work. For each session it sets up the workdir (the working directory) and skills, runs his tools, and keeps the work item alive until the session is done.

```ts
await client.beta.environments.work
  .worker({
    environmentId: process.env.ANTHROPIC_ENVIRONMENT_ID!,
    environmentKey: process.env.ANTHROPIC_ENVIRONMENT_KEY!,
    workdir: '/workspace',
    tools: (ctx) => [myCustomTool],
  })
  .run(AbortSignal.timeout(60 * 60_000));
```

He supplies the tools, here his own `myCustomTool`, through a factory that is called with each session's context.